List Deployment Runs, the beta Managed Agents endpoint that returns deployment run records, is reached on Google Cloud (Anthropic managed) through the host `claude.googleapis.com`. The Google Cloud project and the workspace ID are both part of the path, the location is `global`, and the usual `/v1/deployment_runs` path comes after an `invoke` segment:

```
https://claude.googleapis.com/v1/projects/$ANTHROPIC_GOOGLE_CLOUD_PROJECT/locations/global/workspaces/$ANTHROPIC_GOOGLE_CLOUD_WORKSPACE_ID/invoke/v1/deployment_runs
```

`ANTHROPIC_GOOGLE_CLOUD_PROJECT` holds the project and `ANTHROPIC_GOOGLE_CLOUD_WORKSPACE_ID` holds the workspace ID.